**The stderr tail in `Claude Code process exited with code N`**

`Claude Code process exited with code N`, the exit error of the TypeScript Claude Agent SDK, ends with the tail of the CLI's stderr whenever the CLI wrote to stderr. Only the tail is included. Pass a `stderr` callback in the query options to capture the full stream.

```typescript
const options = {
  stderr: console.error,
};
```

A process killed by a signal is reported in the same form, as `Claude Code process terminated by signal <name>`.